**Field Guide: What a Failing Eval Transcript Is Telling You**

When a `/claude-api hillclimb` loop on a Claude-powered app stops improving, the leftover failures are sorted by root cause from their transcripts. "Artifact" below means whatever the loop has been editing, and "harness" means the machinery that runs the eval cases. These are some of the signs to look for.

**The run never produced anything scorable.** An auth failure, a timeout, a rate limit or an environment setup problem ended the case early. File it under harness / infra. The harness needs repair, and until it is repaired these errored cases are left out of the denominator.

**The score is zero, but the transcript shows infrastructure trouble.** Exhausted retries, stall ceilings and empty outputs are the markers. Some harnesses record such a failure as a score instead of raising an error, so these zeros also count as harness / infra. Settle how they are handled before comparing any scores.

**The model under test guesses or searches for a fact.** If the model never had the fact it needed, this is an artifact gap. The ordinary content loop exists for this case, so it continues.

**The fact was in the artifact, yet the model did not reach it.** This failure is structural. Two signs that span cases or rounds put failures in the same bucket: a review finding that comes back round after round, and a single dimension, such as a language or a provider, that lags no matter which feature is targeted.

**Nothing matches.** The full set has five buckets: the three above plus grader disagreement and variance. A failure outside all five should not be squeezed into one. It suggests that the artifact may not be the bottleneck for that slice of cases, so offer to change the target.